Per-screen scores, a comparison with the team's product and a short list of patterns to copy or skip can all come from one request in Claude Cowork. That request tells Claude to score every competitor screen against "Nielsen's ten heuristics plus our three custom ones," to note where each competitor is "stronger or weaker than us," and to finish with "the three patterns worth stealing and the three to avoid." This is the heuristic audit prompt suggested by Claude Academy, and it opens with "Run a heuristic audit of these competitors."